Before a quarterly meeting, an independent advisor scans her talking points for a retired couple. Her portfolio platform has raised a warning on one of their funds, and she half expects the notes to tell her to sell it. They only list it as a topic for conversation.

That wording follows the fund-health rules in the Claude for Financial Advisors plugin from Anthropic. A fund-health flag is a health warning that a connected platform returns on a fund the portfolio holds. The rules tell Claude to word such a flag as something to discuss and never as a move on the holding, and they name the moves to avoid: review, swap, trim, sell. The flag is the platform's finding about the holdings as they stand and is not a recommendation. In this plugin, Claude gathers and presents information, while the advisor exercises judgment and makes the recommendation.